Some tiles in a chess club's Windows coaching app stay blank, at times a player's video and at times a shared board. Lucía wants to log each failed attempt to display them, with the cause where one is available.

The Zoom Video SDK for Windows reports failed canvas subscriptions through two callbacks of `IZoomVideoSDKDelegate`, its C++ event interface. According to the Windows API reference in the Zoom plugin of Anthropic's knowledge-work-plugins repository, both pass a user and a `void* handle`, but only the video version carries a failure reason. `onVideoCanvasSubscribeFail` takes a `ZoomVideoSDKSubscribeFailReason` as its first parameter. `onShareCanvasSubscribeFail` has no reason parameter and passes an `IZoomVideoSDKShareAction*` last. Lucía's log gets a reason directly from the callback for video failures only.

```cpp
virtual void onVideoCanvasSubscribeFail(ZoomVideoSDKSubscribeFailReason fail_reason,
                                       IZoomVideoSDKUser* pUser, void* handle) = 0;
virtual void onShareCanvasSubscribeFail(IZoomVideoSDKUser* pUser, void* handle,
                                       IZoomVideoSDKShareAction* pShareAction) = 0;
```